**Wording the confirmation after a customer approves**

A customer's Claude organization may have no billing set up yet and still complete a connection to your OAuth app through Linked billing (beta, Claude API). A successful exchange of the authorization code therefore doesn't prove that Anthropic can charge that organization. Keep the confirmation in your product to what the exchange shows: avoid saying that billing is active, and tell the customer that they are linked.